Claude Fable 5.2 and Claude Fable 5.1 were compared in Anthropic's runs, and the newer model did not come out as a clear saving. On a coding benchmark, Claude Fable 5.2 at its default effort cost more per solved task than Claude Fable 5.1. On one research benchmark, Claude Fable 5.2 cost less per task but scored lower. An upgrade proposed for cost reasons therefore needs measurement on the application's actual workload before anyone assumes that it reduces spend.